**Comparison: x-ads-conversion-qa and x-ads-attribution**

Conversion tracking and attribution are two of the areas covered by X Ads - Automations.app, a plugin on the Claude marketplace with 12 read-only X Ads (Twitter Ads) skills. Its other areas are campaign planning, delivery, creative, audiences and optimization. Two skills in the plugin set X's platform numbers against an advertiser's own records, and they differ in what they examine.

| | x-ads-conversion-qa | x-ads-attribution |
|---|---|---|
| First instruction to Claude | Confirm details of the event | Create a side-by-side ledger |
| Items covered | Event name, account, intended trigger, first/last observed occurrence | Dates, currency, event, date basis, click/view windows, models, coverage, deduplication, revenue, maturity |
| What is set together | Confirmed business events and platform events | X attributed conversions and observed site/CRM results |

The QA (quality assurance) skill concentrates on the event itself. It has Claude confirm what the event is called, which account it belongs to, what is meant to trigger it, and when it was first and last observed. Those confirmations are to come from sanitized summaries. The comparison between confirmed business events and platform events is made over matched dates.

The attribution skill lays out the terms on which results are counted. Its ledger has ten items, including click/view windows and deduplication, which is the removal of repeated counts. Claude is told to show two sets of results: the conversions that X attributes, and the results observed on the site or in the CRM (customer relationship management) system.